Sometimes a Claude Managed Agents session cannot move forward until the client application answers it: a tool call needs an allow or deny decision, or a custom tool has to be run by the client and its result returned. The turn is unfinished at that point, so the right response is to send the awaited event and stay attached to the event stream. The session announces this state with a `session.status_idle` event whose `stop_reason.type` is `requires_action`, the idle reason on which a client loop should not break.